**Q: I'm new to this. In the oncall-kit sample STACK.md, what do the green check marks and the warning sign in the table mean?**

They report probe results. In the fictional run1-webshop `STACK.md` of anthropics/oncall-kit, each capability is bound to a connection or channel, and each binding carries the result of a probe, an attempt to use it. The `metrics` probe listed dashboards, the `logs` probe ran a test query, and the `code` probe read CODEOWNERS and recent PRs.

A success is marked ✅. A partial failure is marked ⚠️ and is carried into the file's "Gaps" section. Six of the seven rows in this example have ✅. The `pager` row has the warning: "⚠️ read last 5 incidents OK; listing services 403'd".